Claude Cowork's built-in browser, a browser that Claude operates within the Claude desktop app, was described in Anthropic's August 26, 2026 announcement as rolling out over the coming week. The rollout covered four plans: Pro, Max, Ultra, and Team. The operating systems listed for the desktop app were macOS, Windows, and Linux (in beta).